Priya plans release schedules for a small logistics software company, and she keeps a calendar of dates when outside services change under her team's feet. An engineer mentioned that the quicker response option they use with their Claude model is going away, and she needs to know which day to circle.

The day is November 30, 2026. In a changelog entry dated October 30, 2026, and marked as a deprecation, Anthropic announced that fast mode for Claude Opus 4.8 ends on that date. Fast mode is the feature that a request asks for with the setting `speed: "fast"`.

The announcement came a month before the end date, so Priya schedules the work inside that window. Anthropic's stated path for anyone who wants to keep using fast mode is to migrate to Opus 5.5.